The request ID of a refused Claude Platform request is one of the two things to include when you ask Anthropic about the refusal. The other is the ID of the user profile that the request carried, the `uprof_` identifier for that end customer. Send both, including in cases where the profile's enforcement fields show no restriction or ban, since Anthropic can refuse a request for a reason those fields don't show.